**Agent A extracts data and agent B checks it. What's the mechanism for passing A's results to B in a Claude Managed Agents multiagent session?**

Files on disk. Every agent in a multiagent session (beta) runs in its own thread, an event stream with a separate conversation history, so B never sees what A said or did in its turns. All threads do use one container and one filesystem, which means anything A writes is there for B to read.

The lead agent has to connect the two steps. Each task it hands out should name the paths to read from and the paths to write to: A is told where the inputs are and where to save its output, and B is told where that output and the originals are. Add that rule to the lead's `system` prompt.